Adding a terminal, diff, browser, or file pane to a Code tab session in the Claude Desktop app depends on which buttons you have, so hover over the icons at the top of the session to read their names. **Terminal**, **Changes**, **Browser**, and **Files** each open their pane directly. With **Show side panel** or **Hide side panel**, choose from the panel's list or **+** menu. The fallback sits in the **⋯** menu after the session title: **View options** or **More > View options**. Those menus, like the side panel, open **Plan** and **Background tasks** once they have content.